Which platform client of the Anthropic Python SDK needs nothing beyond `pip install anthropic`? Microsoft Foundry's does: `AnthropicFoundry` has no extra dependencies. The other five classes are also part of the base package, but each relies on a pip extra. `AnthropicBedrockMantle` and `AnthropicBedrock` share `bedrock`, `AnthropicVertex` uses `vertex`, and the two beta clients, `AnthropicAWS` and `AnthropicGoogleCloud`, use `aws` and `google_cloud` respectively.

```bash
pip install anthropic
```

```python
from anthropic import AnthropicFoundry
```